`path_patterns` (`pathPatterns` in the Java and PHP SDKs, `PathPatterns` in C# and Go) is the list inside a Claude Tag domain entry's `match` object that selects requests by path. A domain entry is a Bundle's allow or block rule. Every item in the list is an RE2 regular expression, and it is tested against the request's decoded path with the query string removed. The Claude Tag API is in beta and available only to Claude Enterprise organizations.

```json
{
  "match": {"hosts": ["example.com"], "path_patterns": ["^/docs/"]},
  "action": {"type": "allow"}
}
```